**Q: My admin calls worked fine earlier, and now everything returns 401. I thought the token in `ANTHROPIC_AUTH_TOKEN` would refresh itself?**

Nothing refreshes it in that variable. The `org:admin` token, which manages a Claude Console organization, is short-lived, so 401 responses are your cue to renew it by hand with the `ant` CLI.

Start by rerunning the export, which fetches a new token if the old one has expired. For a profile named `admin`:

```bash
export ANTHROPIC_AUTH_TOKEN=$(ant auth print-credentials \
  --profile admin --access-token)
```

Should the 401s continue, sign in again. Use the same `ant auth login` command as the first time, such as `ant auth login --profile admin --admin`, and then run the export once more.